**Labeling a traced Claude API request with its conversation (Ruby)**

When a Ruby program needs its OpenTelemetry tracing to identify which conversation a Claude API request belongs to, the identifier is passed along with that request. With the Anthropic Ruby SDK, a call such as `client.messages.create` takes `request_options:` next to `model:`, `max_tokens:` and `messages:`, and the identifier goes there as `{open_telemetry: {conversation_id: "conv_42"}}`.

```ruby
client = Anthropic::Client.new

client.messages.create(
  model: "claude-opus-5-6",
  max_tokens: 1024,
  messages: [{role: "user", content: "Hello, Claude"}],
  request_options: {open_telemetry: {conversation_id: "conv_42"}}
)
```